**The `page` query parameter for Bedrock thread events**

`page` is an optional string query parameter of List Session Thread Events, the beta Claude Managed Agents endpoint on Amazon Bedrock (`GET /anthropic/v1/sessions/{session_id}/threads/{thread_id}/events`). Its value is a pagination cursor taken from the `next_page` field of a previous response. The cursor is opaque, so it is passed back as received. Pagination is forward-only, which means that `page` advances to later results and does not step back.